When a Python service starts a Claude Managed Agents session for each incoming request, all those sessions can share one agent, because agents persist and carry versions. The request handler therefore only calls `client.beta.sessions.create` with an agent ID saved earlier. Producing that ID is a one-time setup job, and the call that does it is `client.beta.agents.create`, which stays out of the handler.

```python
def handle_request(client, stored_agent_id, stored_environment_id):
    return client.beta.sessions.create(
        agent=stored_agent_id,
        environment_id=stored_environment_id,
        async_tools={"type": "enabled"},
    )
```